A technician facing several possible causes of a breakdown needs a way to separate them, so each cause on the ranked list arrives with the cheapest test that would distinguish it from the others. Alongside that test come the supporting evidence, the expected fix, and the particular earlier work orders on which the candidate rests. This is how `breakdown-diagnosis`, the machine-failure skill in Anthropic's Claude for Manufacturing plugin, lays out every candidate it ranks.